Leaders sometimes look for a score or an end point that shows their organization has become fluent with AI. Claude Academy's framework provides neither, since it offers no rubric, no "good rating" and no finish line. What it gives them is a way to set AI strategy by looking at people's mindsets, their skills and their access as connected parts of one system. Claude Academy calls this framework the AI fluency ecosystem.